**`keep-names.sh` in self-hosted Claude Managed Agents**

`keep-names.sh` records your database and volume names in `.env`, so that an upgraded Docker Compose stack of self-hosted Claude Managed Agents finds your data. Run it as part of this command, from the old Compose directory, while the old stack is running:

```bash
releases="<directory>"
tar -xzf "$releases/<archive>.tar.gz" -C "$releases" &&
sh "$releases/<archive>/compose/keep-names.sh" && cp .env compose.config.yaml "$releases/<archive>/compose/"
```

Here `<directory>` is the full path of the directory holding the new archive, and `<archive>` is the archive's file name without `.tar.gz`.